Scheduling and long-running work in Claude Tag, the Claude agent in Slack, covers three patterns. A task can run on a schedule, which is called a routine. It can follow a pull request and act when that pull request changes. Or it can keep going across many turns in one thread. The same channel access applies whether a person or a schedule started the task.